The Video SDK Linux 5-Minute Preflight Runbook in the Zoom plugin (Anthropic's knowledge-work-plugins repository) carries a warning about naming: "SDK/API names can drift by version; validate current names against docs/raw-docs before release." The official docs it lists are https://developers.zoom.us/docs/video-sdk/linux/ and https://marketplacefront.zoom.us/sdk/custom/linux/. The raw docs it lists in the repo are `raw-docs/developers.zoom.us/docs/video-sdk/linux/` and `raw-docs/marketplacefront.zoom.us/sdk/video-sdk/linux/`.